**Q: I'm configuring an outbound proxy that allows requests by URL path. Which prefixes cover everything in the Claude Enterprise Plugins API?**

Two prefixes are enough. The API has 18 endpoints spread over five resources, and four of those resources share the first prefix:

- `/v1/organizations/plugins` holds plugins, plugin versions, installation settings and shares. The last three are nested under a plugin's ID, for example `/v1/organizations/plugins/{plugin_id}/versions`.
- `/v1/organizations/plugin_marketplaces` holds plugin marketplaces, including the two validation endpoints.

Watch the spelling when you write the rules: the second path begins with singular `plugin_`, so a rule for `/v1/organizations/plugins` will not match it.